**Machines have no outbound git access at all. How do we distribute Claude Code plugins?**

Combine three things. First, build a seed: a plugins directory populated at build time, which Claude Code finds through `CLAUDE_CODE_PLUGIN_SEED_DIR` and loads in place without cloning. Second, use `directory` or `file` marketplace sources that live on a shared mount. Third, set this variable:

```bash
export CLAUDE_CODE_DISABLE_NONESSENTIAL_TRAFFIC=1
```

Be aware that the variable also turns off plugin auto-update. Seed marketplaces have `autoUpdate` forced off regardless, since Claude Code never writes to a seed. The seed's plugins still need `enabledPlugins` entries in managed settings or the repository's `.claude/settings.json`, and any marketplace allowlist you enforce must allow the source the seed was built from.